A technology consultant supports three advisory practices. One has no portfolio software, one has a system that only runs reports, and one treats its portfolio software as the authority on balances. He wants to know what gets pulled from the custodian in each. The `/pre-meeting` skill in Anthropic's Claude for Financial Advisors plugin divides custodian data into a shared group, which overlaps with the portfolio platform, and a custodian-only group. With no portfolio platform connected, the custodian's read carries both. With a report-only system, it also carries both. That system supplies none of the shared group, so no book-of-record question is asked, and its reports still run for what a custodian doesn't report. When the advisor names the portfolio platform as book of record, the custodian is read for the custodian-only group alone.